**One project's attachments aren't in date order like the rest. Why?**

*My script assumes `created_at` always increases down the list, and a single project breaks it.*

That project is likely in the new projects experience, the version where Claude runs the work in remote sessions. For those projects, Claude's Compliance API sorts attachment results by file path rather than by `created_at`.

Your assumption matches the sort key elsewhere: List project attachments orders entries by `created_at` ascending and breaks ties by `id`. List projects returns projects by creation date ascending, so the oldest come first. If your script needs one consistent order across both kinds of project, sort the attachments yourself after fetching them. These endpoints are available only to Claude Enterprise organizations.